**Questions and answers: adding a team clock to a Messages API loop**

These answers describe the Python agent loop in the Claude Cookbook recipe "Multi-agent teams under latency pressure and budgets", in which the harness appends an elapsed-time line such as `[elapsed 252s]` to the newest user message of every agent's request. The recipe defaults to `claude-fable-5-1`. Its latency incentives have not been fully tested on Claude Opus 5 and earlier models.

*Does a number that changes on every call ruin prompt caching?*
Normally it does not. The loop sets the top-level `cache_control`, which enables automatic prompt caching. The new line is added at the tail of the conversation, so the content ahead of it is usually still a cache hit next time. Agents that accumulate many tool results are the ones for which caching matters.

*Should thinking be removed from a response before it is stored?*
No. The response content may include thinking, and it enters the history exactly as returned.

*Which blocks need an answer from my code?*
Only client-side `tool_use` blocks need a `tool_result` from the harness.

*Can the clock be updated during a long response?*
It cannot. Lines are added only between API calls. While the server samples a response, including any server-side tools it runs there, nothing can be injected, and the agent works from the last line it saw until the call returns.

*How do I verify what an agent was shown?*
Read the run's log afterwards. The loop writes `[task]`, `[clock]` and `[report]` entries, and each log record has this shape:

```python
hub.log.append({"seconds": round(clock.elapsed), "agent": name, "text": text})
```